Several unrelated fixes should not share a patch in an ordinary round of eval hill-climbing on a Claude-powered app. A round tests a single explanation for the failing cases, and its patch stays or goes as a unit no matter how many locations it edits. There is one exception, for gaps so small that the eval cannot measure any of them individually. Those are grouped together in what is called a breadth pass.